Renewing a customer's OAuth tokens correctly in Linked billing, part of the Claude Platform OAuth beta, comes down to three habits. Leave `scope` out of the request. Reload the client assertion, the JWT that authenticates your app, from its file each time instead of caching it. Note the clock before sending, and count both lifetimes from that instant. In Python, where `body` is the parsed JSON response:

```python
issued_at = int(time.time())  # taken before the refresh is sent
# ... send the refresh, then parse the response into body ...
expires_at = issued_at + body["expires_in"]
refresh_expires_at = issued_at + body["refresh_token_expires_in"]
```